**From "started" to "finished" in two messages**

A slow custom tool can report twice. First your application tells Claude that the work has begun (a running result), and later it hands over the output (a late result). Between the two, Claude needs some means of pausing, so `tools` includes the wait tool and your code replies whenever Claude calls it. Together, these pieces make up async tool calls on the Claude API. They work on models that support async tools and inside a tool loop that the developer maintains.